An online tutoring company already pipes Cowork and Claude Code telemetry into its log platform, and a developer wants to build a "read the whole conversation" page from those logs. The tool steps come out thin.

OpenTelemetry logging carries less session content than Compliance API transcripts. Prompts and responses are included subject to content-capture settings. Tool inputs are truncated summaries, tool results are metadata such as size and success, and files are recorded as paths. Claude Code can additionally capture tool result content and file contents through optional, size-capped settings.

For retrieving session content, Anthropic recommends the Compliance API, available to Claude Enterprise organizations. Its transcripts include tool inputs and tool result text, each cut at 10,000 bytes by default with up to about 1 MiB on request. For sessions on users' machines, the call is `GET /v1/compliance/apps/sessions/local/{session_id}/messages`.